**Q: Does dynamic filtering change how Claude's web fetch tool is treated under zero data retention?**

Yes. Web fetch is available on every model and is eligible for zero data retention (ZDR), with restrictions for Covered Models. However, `web_fetch_20260209` and later versions are not eligible for Legacy ZDR or EFS ZDR by default, because they use dynamic filtering, in which Claude writes and runs code to filter fetched content before it reaches the context window. To turn dynamic filtering off, set `"allowed_callers": ["direct"]` on the tool:

```json
{"type": "web_fetch_20260318", "name": "web_fetch", "allowed_callers": ["direct"]}
```

Website publishers might also retain request data, such as fetched URLs and request metadata, under their own policies.